# The life of a `thinking` block on Claude Opus 5.6

A Messages API response is a list of content blocks, each labeled with a `type`. The `thinking` block is the kind associated with the model's reasoning, and code for Claude Opus 5.6 meets it at three moments.

**Arrival.** Since thinking is active for all Claude Opus 5.6 requests, a `thinking` block may lead any response. Developers coming from Claude Opus 4.8, 4.7, 4.6, 4.5 or 4.1 may never have handled one, because those models keep thinking off until it is requested.

**Reading.** Position no longer tells you what a block holds. Indexing with `content[0].text` fails when thinking comes first, and a stream handler that takes block one for text fails likewise. The dependable approach is to branch on `type`. With default settings, a `thinking` block from Claude Opus 5.6 has no text in it. The reasoning is concealed, and so are progress updates, the term for text between tool calls that goes beyond a sentence or two. A short remark between tool calls is different: it remains an ordinary `text` block.

**Return.** An empty block can look disposable, but it isn't. When the application sends tool results, it has to echo the assistant message in the form it was received, with the empty blocks included. If thinking blocks are modified, shuffled or only partly retained, the request gets a 400 error.

The reading and return stages therefore treat empty blocks differently. An interface has nothing to show for them, while the conversation history sent back with tool results has to keep them in place.